**Timeline: Anthropic Ruby SDK releases, 7 to 19 August 2026**

**2026-08-07, version 1.61.0.** Four capabilities gained support: session budgets, the advisor tool, pinned inference location, and automatic loading of skills from GitHub. The advisor tool had an earlier history in the SDK, since 1.32.0 (2026-04-09) had added it as a beta.

**2026-08-13, version 1.62.0.** Dream creation received `output_behavior`. With it, a caller chooses either to have a new memory store created or to have the input store updated in place. Dreaming itself had been supported since 1.56.0 (2026-07-16).

**2026-08-18, version 1.63.0.** Ruby tools built on `BaseTool` gained `tool_options`, which covers settings including `strict` and `cache_control`.

**2026-08-19, version 1.64.0.** The Files API and the Skills API became generally available (GA). Toolsets for computer use and for browser use were added in the same release.

**2026-08-19, version 1.65.0.** A second release that day extended Claude Managed Agents with web search config and self-hosted sandbox memory. Self-hosted sandboxes and their sandbox helpers had been supported since 1.42.0 (2026-05-19).

Because 1.64.0 and 1.65.0 share a date, the date alone does not identify which features an installation has. A project that needs the GA Files and Skills APIs needs 1.64.0, while one that needs Managed Agents web search config needs 1.65.0.